**`list_amount` and other additions over the legacy reports**

`list_amount`, the cost at list prices, is one of several things the beta Usage and Cost Analytics API adds to Claude's legacy Usage and Cost API. Cost rows state the actual `service_tier`, not only `standard` or `batch`, and `amount` has six decimal places, such as `"123.450000"` in place of `"123.45"`. Code execution, absent from the legacy usage report, shows up as usage rows with `model: null`. Both endpoints add `requests`, and usage rows add `total_tokens`. Cost rows grouped by `cost_type` or `token_type` have `requests` set to `null`.